A training coordinator gave every marketer and account manager access to an AI tool, yet few of them use it. She wants to learn what got non-engineers at another company started.

At HubSpot, Claude projects were the catalyst for adoption among the marketing and customer success teams, according to HubSpot's Claude case study. Chief Marketing Officer Kipp Bodnar explained the pattern: "Once somebody's done the hard work of finding the right context and creating a project with strong instructions, it just starts getting used and adopted." In his account, somebody gathers the context and writes the instructions first, and use spreads from there. The reach went past the original purpose, as Bodnar added: "Those projects covered the tangential use cases that other teams needed."